A freight-forwarding firm is about to sign a client contract that runs well into 2027, and its shipment-email classifier is built on Claude Fable 5.1. The account manager wants a date she can rely on. So far the developer has only guessed, counting forward from the model's launch.

Claude Platform answers this on its "Model deprecations" page, https://platform.claude.com/docs/en/about-claude/model-deprecations. That page gives a Claude model's lifecycle status and its retirement commitment, which removes the need to estimate.

Claude Fable 5.1 was released on September 1, 2026, has the status Active (legacy), and retires not sooner than September 1, 2027. That wording sets an earliest date and does not fix a shutdown day. Because Claude Fable 5.2 is the current Fable model and Anthropic suggests considering a migration to it, the developer adds that move to the contract's timeline.